**New to Claude Code here. I copied the login code from my browser, but when I paste it at the `Paste code here` prompt, nothing shows up. Is the code bad?**

More likely, your terminal's paste binding isn't reaching the input field of the interactive login prompt. First try the terminal's alternate paste shortcut, which in Windows Terminal is often right-click or Shift+Insert.

If that also fails, log in from your shell with this command, which reads the pasted code from standard input:

```bash
claude auth login
```

Copy the URL it prints, sign in through a browser, and paste the resulting code. The fallback isn't limited to WSL2, SSH, or containers. It also applies on native Windows and in any terminal where pasting into the interactive prompt fails.